**Separating what Claude should do from what it should read**

Many prompts combine a request with documents, such as a request to summarize a returns policy followed by the old and new policy text. To keep the request distinct from the reading material, treat it as a part of its own and wrap it, just as the documents are wrapped in `<old_policy>` and `<new_policy>`. In a Claude Platform prompt, a fitting pair of XML tags (angle-bracket labels) for that part is `<instructions>` before it and `</instructions>` after it.